By habit, the engineer behind a wedding-venue finder puts the prompt-cache marker on whichever tool comes last in the list. The last entry is now `browser_toolset_20260801`, and he has just set all of its enabled members to load on demand.

That marker needs to move. The entry is a client toolset on the Claude Messages API, a fixed group of member tools that his application runs, and its members now use `defer_loading`, so they load through tool search. Deferred definitions are not part of the cached prefix. For that reason `cache_control` shouldn't go on a toolset entry whose members defer.

He sets the breakpoint on a non-deferred tool instead, for example his own venue-availability tool:

```json
"cache_control": { "type": "ephemeral" }
```

The advice holds for `computer_toolset_20260801` too. When members don't defer, `cache_control` can sit on the toolset entry, but never inside `configs`.